A stop-reason-driven conversation loop for Claude on Amazon Bedrock serves questions that need a tool and questions that do not, with no special cases. Here `run_conversation` is a developer-written Python loop that offers a datetime tool and continues only while the stop reason is "tool_use", and `add_user_message` is a helper that appends a user message:

```python
messages = []
add_user_message(messages, "What time is it?")
run_conversation(messages)

messages = []
add_user_message(messages, "What is 1+1?")
run_conversation(messages)
```

Claude calls the datetime tool for the first question and answers the second directly.